**Questions a revenue leader might ask before expanding Claude in sales**

*What determines how much a sales organization gets out of Claude?*
Anthropic's answer, in its September 15, 2026 article "Building an AI-native revenue organization," is that it depends on what the organization has built around Claude. One part is the set of systems that Claude can read and write. The other is whether Claude has been given the access and controls needed to take on more complex work.

*Has any company reported a return?*
The article cites Cox Communications, which reported a 7x return in its first year of AI investment. The company also cut the cost of validating and enriching sales leads by 86%, and accuracy rose from 18% to 97%.

*How can a leader tell where the organization stands now?*
Anthropic's guide of the same title includes a maturity model for this purpose. It shows an organization's position today and what reaching the next level requires.

*What can go wrong when Claude is deployed to everyone?*
Org-wide rollouts can stall, and the guide covers the pitfalls that cause this.

*Is there something practical to begin with?*
The guide provides checklists for getting started.